Sometimes the application knows best when a conversation has reached a good point to summarize, such as after a coding agent finishes one phase of a task. Claude Fable 5.2 lets the developer choose that moment and have older turns replaced with a summary. Doing it this way helps the history stay append-only, which the API's prefix check on thinking blocks demands. The beta feature is compaction on demand, enabled by sending the header `compact-2026-09-04`.